**Sending images and PDFs to Claude from Python: release order**

Images were the first of these media types that the Anthropic Python SDK accepted in messages, starting on 2024-03-04 with version 0.17.0. PDFs followed on 2024-11-01 with version 0.38.0. Pointing to either kind of content by its URL came last: that capability shipped on 2025-02-27 in version 0.48.0, under the name URL source blocks.